**Q: Claude Code is terminal-only, right? I don't really live on the command line, so I assumed it wasn't for me.**

The terminal is only one of the places where Claude Code runs. The coding agent is built into Claude Desktop, Anthropic's desktop app, so you can use it from there. It also runs in supported IDEs, which suits people who prefer to stay in their editor. That gives you three options: Claude Desktop, a supported IDE, or your terminal. Keep in mind that the IDE option applies only to supported IDEs.